# Decision guide: turning Claude Code hooks off

Hooks are handlers that Claude Code runs automatically at points in a session. The way to stop them depends on how many you want stopped, for how long, and who configured them.

**One hook from a settings file, permanently.** Delete its entry from that file. The file watcher normally picks up direct edits to hooks in settings files automatically.

**One hook, temporarily.** No such switch exists. An individual hook can't be disabled while it stays in the configuration.

**Every hook, temporarily.** Add this to your settings file, which leaves the hook definitions in place:

```json
{
  "disableAllHooks": true
}
```

The value that counts is the one remaining after settings precedence applies. A project whose `.claude/settings.json` contains `"disableAllHooks": false` overrides the `true` in your user settings, and hooks keep running there.

**Every hook, for a single run.** Pass the setting on the command line:

```bash
claude --settings '{"disableAllHooks": true}'
```

This takes precedence over project and local settings, so it works whatever the project says about `disableAllHooks`.

**Hooks your administrator configured.** None of the choices above stops these. `disableAllHooks` respects the managed settings hierarchy: set in user, project, or local settings, it can't disable hooks that come from managed policy settings. Only `disableAllHooks` at the managed settings level turns managed hooks off.

| Goal | Action |
| :- | :- |
| Drop one settings-file hook | Delete its entry |
| Pause all non-managed hooks | `"disableAllHooks": true` |
| Pause them for one run | The `--settings` flag shown above |
| Pause managed hooks | `disableAllHooks` in managed settings |